Build logs pile up quickly in an agent that triages failing CI jobs. The platform engineer behind it would like the history condensed well before it gets huge, and first considers 40,000 tokens, or perhaps every ten tool calls.

Neither idea fits threshold compaction, the beta Claude Messages API feature that summarizes older context once input reaches a set size. Its `trigger` counts input tokens only: `input_tokens` is the sole supported type. The `value` must be 50,000 or more, and it is 150,000 when omitted. A setting of 60,000 gets close to the goal. In Python, on Claude Opus 5.6:

```python
response = client.beta.messages.create(
    betas=["compact-2026-01-12"],
    model="claude-opus-5-6",
    max_tokens=16000,
    messages=messages,
    context_management={"edits": [{
        "type": "compact_20260112",
        "trigger": {"type": "input_tokens", "value": 60000},
    }]},
)
```